Compaction on demand and mid-conversation tool changes are two beta features that help a Claude Fable 5.2 conversation stay append-only, as the API's prefix check requires. That check returns a 400 error if content ahead of a thinking block has changed. Compaction on demand, turned on by the `compact-2026-09-04` header, replaces older turns with a summary at a moment you pick. Mid-conversation tool changes add or remove tools through a `role: "system"` message, leaving `tools` unedited. Each feature has its own model and platform availability.